You sent a `browser_state` tab inventory from your browser executor, yet no tab summary reached Claude. With the Claude API's browser use tool (`browser_toolset_20260801`), check three conditions. Was the call a `zoom`? Did the result lack a `text` block and also report no download event? Was `tabs` empty on a call with no `tab_id` input, leaving nothing to name? A yes to any of these means the API renders no `Tab Context` footer for that result.